**Q: I figured Tines picked Claude purely because of leaderboard rankings. Correct?**

Not quite. Tines' Product lead Stephen O'Brien praised the Claude family's leaderboard results, but Anthropic's case study says the deciding factor was Claude's availability in Amazon Bedrock, which addressed Tines' strict security requirements. Tines, a workflow automation platform for security and IT teams, runs on Amazon Web Services (AWS), where Claude is offered. O'Brien said: "This enables us to build on AI models without networking over the public Internet, or introducing additional subprocessors of our users' data." He named two benefits: no networking over the public Internet, and no additional subprocessors handling Tines users' data.